**We convert Claude API responses into our own `ChatMessage` class, store those, and convert back. Could that alone hurt thinking on Claude Fable 5.2?**

Yes, if the round trip is lossy. Claude Fable 5.2 has preserved thinking, so a replayed `thinking` block is valid only when the `system` prompt, the set of `tools` and the earlier messages match what its `signature` recorded. If your class loses or alters anything, the history you send differs from the original even though nobody meant to edit it. Look for two similar accidental changes while you are there: a system prompt re-rendered between requests, and a tool list that grows when a plugin connects. Each one changes content that was already sent.